**Fixing a typo in an old reminder**

A developer corrects the spelling in a reminder string and deploys, and the harness rebuilds all past reminders with the new wording. Running conversations now differ from what was sent before. On Claude API models that verify replayed reasoning against the earlier messages (Sonnet 5.5+ and Claude Haiku 5.5 among them), thinking after the first changed copy is invalid. Dropping a copy or refilling it with fresh values has the same effect. The preserved-thinking check makes no exception for reminders, so sent copies are replayed unchanged.